**Briefing: moving Jira Cloud searches to `/search/jql`**

*What changed.* The endpoint reference in the `jira-api` skill of Anthropic's claude-tag-plugins repository records that `GET/POST /rest/api/3/search` was removed from Jira Cloud and returns `410 Gone` (CHANGE-2046). The same holds for `/rest/api/3/search/id`. The only supported issue search is enhanced JQL search at `GET/POST /rest/api/3/search/jql`, where JQL is the query language passed in the `jql` value, and callers must migrate to it.

*What the request accepts.* A POST body may contain `jql`, `fields`, `maxResults`, `nextPageToken`, `expand`, `properties`, `fieldsByKeys` and `reconcileIssues`. Three rules need attention. The query must be bounded, meaning it has at least one filter clause. The `fields` value defaults to `id` only, so it should always be passed. The `expand` value is a comma-delimited string and not an array.

*How results arrive.* The response has the shape `{issues, isLast, nextPageToken}`. Each further page is requested by sending `nextPageToken` back, and the token is absent on the last page. `maxResults` defaults to 50 and can reach 5000 when only `id`/`key` is requested.

*What is missing.* No total count is returned. Code that needs a number can call `POST /rest/api/3/search/approximate-count` with a `{"jql"}` body, which quickly answers `{"count"}`, an approximate figure.

*Help with queries.* `POST /rest/api/3/jql/parse`, given `{"queries":["..."]}`, validates JQL and shows the parsed structure. `GET /rest/api/3/jql/autocompletedata` lists fields, functions and reserved words, and `GET /rest/api/3/jql/autocompletedata/suggestions` suggests field values from `fieldName` and `fieldValue`.